**Telling a service account which user to act as**

A sysadmin at a property management company wants Claude to read the maintenance team's mailbox and calendar from a channel. She is adding a **Custom connector** in Claude Tag with a GCP service-account key and is looking for the place to say whose data the service account should work with.

The **Subject** field does that. It takes a user email, which the service account impersonates via domain-wide delegation. She enters the address of the maintenance user, for example `maintenance@yourcompany.example.com`.

The form marks **Subject** as optional, but it should be set for Google Workspace data: Drive, Calendar, Gmail and Docs. The impersonation depends on a setting outside Claude Tag, since the service account needs domain-wide delegation configured in the Google Admin console.